Halfway through writing her own loop to fetch jobs for a Claude agent, the developer at a sign-printing shop stops to ask whether the plumbing already exists. The agent's sandbox runs on the shop's own computer, next to the layout software.

For self-hosted sandboxes in Claude Managed Agents, where the customer runs the sandbox, these pieces are provided. In code, the names are `EnvironmentWorker.run` and `handle_item`, the poller `environments.work.poller(drain)`, and `beta_agent_toolset`. From a terminal, Anthropic's `ant` CLI offers two worker commands:

```
ant beta:worker poll
ant beta:worker run
```

The `beta` marker is part of both the commands and the toolset name and must be typed as shown. She can build on these names and drop the half-written loop.